**I came across INC-2042 in Anthropic's oncall-kit repo on GitHub, a thread about a deploy-lag alert. Was that a real outage?**

No. In the anthropics/oncall-kit repository, `test-fixtures/corpus/threads/INC-2042.md` is a test fixture (sample data made for testing), and its heading says so: "INC-2042 — 2026-07-05 (FICTIONAL — test fixture)". It does not record a real incident.

The file is a short, invented incident-channel thread. A bot named alerts-bot posts that `deploy-lag` is firing, and a responder called Kai Chen picks it up. Chen looks at error rate by release tag, diffs the release against the previous one and checks canary results in the pipeline. The root cause is given as "deploy lag: migration contention", the fix as "reordered", and at +27m Chen reports metrics back to baseline and resolves it.